**Troubleshooting Claude custom connectors (remote MCP)**

Custom connectors link Claude to remote Model Context Protocol (MCP) servers by URL. These entries cover common surprises.

**"You already have a connector with this URL" or "Your organization already has a connector with this URL."** The URL was added earlier. Search your own connectors for it, or ask an Owner to look in Organization settings > Connectors.

**An error appears on clicking "Add" after choosing "Custom header."** With "API key" sign-in, "Custom header" under Send as is for header names missing from the list. The error shows when the name isn't approved, and you can ask Support to approve it.

**The organization's connector has no "Custom" label.** When a custom connector's URL sits on a domain matching a Connectors Directory listing, as with a Workato workspace URL, Claude displays that service's name and branding instead. The connector remains your own: it reaches the exact URL your owner entered and uses your server's tools. Removing it or adding it again is unnecessary.

**People don't stay signed in.** Check whether the connector's authorization server issues refresh tokens, which it needs to do to keep people signed in. Also check its metadata, because Claude requests `offline_access` when that value appears in `scopes_supported`.

**A detail was entered wrong.** Editing a custom connector means removing it first and then re-adding it with the updated details.